Claude in Chrome is a browser extension that lets Claude read websites, click on them and navigate between pages on behalf of the person using it. In an organization on a Team or Enterprise plan, owners govern the extension in two ways. They decide whether it is available for users to install, and they decide which websites Claude can access through it.